**Aren't images only transmitted on the turn where I add them?**

*My tutoring chatbot lets students attach homework photos as base64. I figured each photo crosses the wire once. Our logs show request bodies ballooning by turn ten, though.*

Each Claude API request in a multi-turn conversation or agentic workflow resends the full conversation history. A base64 photo from turn two therefore puts its full bytes in the payload again on every later turn, which can significantly increase request size and latency as the chat grows.

Upload each photo to the Files API and keep only its `file_id`, the identifier the upload returns, in the history:

```python
{"type": "image", "source": {"type": "file", "file_id": file_upload.id}}
```

Payloads then stay small however many photos accumulate. Amazon Bedrock and Claude Models on Google Cloud (Google managed) accept only base64 sources, so this fix isn't available there.